An extra field can be the reason that the local Microsoft 365 connector, the server built into Claude Desktop on 3P, doesn't appear in settings. The app refuses the connector's managed configuration entry at parse time when the entry carries certain fields, and it records the dropped entry's name in `main.log`. The three fields to look for and remove from the entry are `url`, `transport`, and `command`.